**Q: Halfway through a chat, my user connects a new integration and I'd like Claude to get its tool right away. Can I do that and keep my prompt cache?**

Yes, with a Claude API feature called mid-conversation tool changes, which entered beta on July 24, 2026. It lets you add or remove tools between turns of a conversation while preserving the prompt cache, so it also covers a user who disconnects an integration. Include this beta header in your requests:

```
anthropic-beta: mid-conversation-tool-changes-2026-07-01
```

Check your model first. The beta was released for four of them: Claude Fable 5, Claude Mythos 5, Claude Opus 4.8 and Claude Opus 5. The change takes place between turns, so the new tool arrives with the next turn.